When a presentation styled with the theme-factory skill's Tech Innovation theme needs a bright highlight, the color given that role is `#00ffff`, named Neon Cyan. The role of vibrant primary accent goes to `#0066ff`, named Electric Blue. Both assignments appear in the theme's palette in `skills/theme-factory/themes/tech-innovation.md`, a file in the anthropics/skills GitHub repository from Anthropic.